Fourteen practical Agent Skills for working with Microsoft Clarity come bundled in a single plugin in the Claude marketplace. Someone browsing the Product or Websites categories will find it in both, since those are the two categories assigned to it. The developer is Automations.app, and the plugin's full name in the marketplace is Microsoft Clarity Skills - Automations.app.